On Friday afternoon, Aiko, Primary Owner of a veterinary group's Claude Team plan, requested a download of her organization's data. She left the email unopened over the weekend, and on Monday the link in it no longer worked.

The download link for a Claude organization data export expires 24 hours after it's created, and it may work only once. It also requires being signed in to the account. Aiko can get a new link by repeating the export process: she returns to Organization settings > Data and privacy on the web app or Claude Desktop and clicks "Export Data" again. The same fix applies when a link won't open. This time she should sign in and download the file right away.